`anthropic-java` and `anthropic-java-bedrock` are the two `artifactId` values that a Maven project lists to use the Anthropic Java SDK with Claude in Amazon Bedrock, the Messages API on the `bedrock-mantle` endpoint. They share the `groupId` `com.anthropic` and the version 3.27.0.

```xml
<dependency>
    <groupId>com.anthropic</groupId>
    <artifactId>anthropic-java</artifactId>
    <version>3.27.0</version>
</dependency>
<dependency>
    <groupId>com.anthropic</groupId>
    <artifactId>anthropic-java-bedrock</artifactId>
    <version>3.27.0</version>
</dependency>
```

Each artifact gets a `dependency` element of its own, and the `artifactId` line is the only difference between the two.